Once no ineligible traffic remains in an AWS account, you can switch on zero data retention (ZDR) for your customers on Amazon Bedrock from a terminal, and not before. Read the account's standing in the `anthropic-zdr-platform` program, then enroll it:

```bash
aws bedrock get-trusted-access-program \
  --program-identifier anthropic-zdr-platform \
  --region us-east-1

aws bedrock put-trusted-access-program-account-enrollment \
  --program-identifier anthropic-zdr-platform \
  --opt-in enabled \
  --region us-east-1
```

Run the second AWS CLI command only if the first reports the status `eligible`. A completed opt-in shows as the status `enabled`.